**Briefing: Settlements, Payouts and Payment Links in Razorpay's Claude Plugin**

**Subject.** The Claude marketplace on claude.com lists a Razorpay plugin under the tagline "Turn Claude into your Razorpay Dashboard Assistant." With it, merchants access their Razorpay merchant data directly from Claude.

**The listing's claim.** According to the marketplace page, the plugin makes Claude a merchant dashboard that retrieves business insights in real time. The stated benefits are that merchants understand payment trends and reconcile transactions "faster, with less friction."

**Settlement tools.** The plugin has five tools for settlements. Two are named for settlements in general, `fetch_settlement_with_id` and `fetch_all_settlements`. Two more are named for instant settlements, `fetch_instant_settlement_with_id` and `fetch_all_instant_settlements`. The fifth is `fetch_settlement_recon_details`. The listing's description names generating settlement reconciliation reports among the things a merchant can do from Claude.

**Payout tools.** Payouts have a pair of tools, `fetch_payout_with_id` and `fetch_all_payouts`. Reviewing payout history is another activity the description names. The `_with_id` ending on the first payout tool also appears on two of the settlement tools.

**Payment link tools.** This group is likewise a pair: `fetch_payment_link` and `fetch_all_payment_links`. Monitoring payment links appears in the description as well.

**Count.** Together, the settlement, payout and payment link groups make up nine of the plugin's tools: five, two and two.